# Worked Example: A Device That Ships a GPLv3 Program

Suppose a manufacturer builds a device containing a modified FFmpeg 7.0.2. The anthropics/skills repository lists that version under the GNU General Public License v3.0 in `THIRD_PARTY_NOTICES.md`.

**Hiring a contractor.** Section 2 lets the manufacturer convey the work (enable another party to receive a copy) solely so that a contractor modifies it exclusively for the manufacturer, or provides facilities to run it. The manufacturer must follow the license for material whose copyright it does not control. The contractor works exclusively on its behalf, under its direction and control, and is barred from copying the manufacturer's copyrighted material outside that relationship.

**Shipping.** The manufacturer chooses subsection 6(b) and encloses a written offer of Corresponding Source, the source needed to generate, install, run and modify the work. The offer stays valid for at least three years and as long as spare parts or customer support are offered for the model. Anyone possessing the object code gets either a durable physical medium at no more than the reasonable cost of conveying it, or network server access at no charge.

**Leaving out System Libraries.** An item qualifies if it is normally packaged with a Major Component, is not part of that component, and is not the work as a whole. It must serve only to enable use with the component, or to implement a Standard Interface with a publicly available source implementation. A Major Component is a major essential operating system component (kernel, window system), the compiler that produced the work, or the object code interpreter that runs it.

**Bundling independent programs.** If they are neither extensions of the work nor combined with it into a larger program, and the compilation and its copyright do not limit users' access or legal rights beyond what each work permits, the bundle is an "aggregate." The license does not reach its other parts.